A Kubernetes add-on, a network plugin for example, can by default have access to Secrets in every namespace. That access breaks a requirement for hosting the self-hosted Agent Proxy for Claude Code (public beta) in a pod. Only the cluster's own controllers and administrators may read the Agent Proxy key and the proxy's Secrets. Other workloads and accounts in any cluster, plus identities they can obtain, must also be unable to run on the proxy's node, reach its disk, or get the proxy's or the node's cloud identity. If this can't be confirmed, use a VM.